The task board for a veterinary clinic's vaccination-reminder tool holds four tickets: build the sandbox, start the agent, run its commands, detect the end. The developer expects to code each one.

In Claude Managed Agents (beta), one user event covers them. A session is a running agent instance inside an environment, and events are the messages exchanged with it. When the application sends a user event, the platform provisions a sandbox, runs the agent loop, runs the tools, streams events back, and finally goes idle with `session.status_idle`.

With the Python SDK and an existing `client` and `session`, the application opens the stream first and then sends:

```python
with client.beta.sessions.events.stream(session.id) as stream:
    client.beta.sessions.events.send(
        session.id,
        events=[
            {
                "type": "user.message",
                "content": [
                    {"type": "text", "text": "Write a reminder template to reminder.txt"},
                ],
            },
        ],
    )
    for event in stream:
        if event.type == "session.status_idle":
            break
```